`error.details.error_code` in a Claude Tag API error response (beta, Claude Enterprise only) identifies the cause where one status has several. Access error codes come with status `403`. Settings and channel error codes come with `400`, with one exception: `environment_not_found` comes with `404`. A client that receives a code that isn't documented should handle it by its HTTP status. In the error messages, the word "place" refers to a channel or a workspace.